**Q: We want one Messages API call to return an 80K-token report built from charts and notes. Will Claude Haiku 4.5 manage that?**

The input side fits its abilities, but the output side doesn't. Claude Haiku 4.5 accepts text and images, so your charts and notes can go in, up to a 200K-token context window. It replies in text, and its max output is 64K tokens on the synchronous Messages API, which falls short of 80K. The current models raise both ceilings: Claude Haiku 5.5, Claude Sonnet 5.6, Claude Opus 5.6 and Claude Fable 5.2 each have a 1M-token context window and a 128K max output, enough room for a report of that length.